**Keeping agent conversations somewhere other than one machine**

Priya runs a customer-support agent on several short-lived containers, and she has been copying transcript files around by hand so that a conversation can continue on a different container. The Claude Agent SDK for Python has a feature built for this: `SessionStore`, an adapter interface for storing session transcripts. Version 0.1.64 added full `SessionStore` support at parity with the TypeScript SDK.

That release defined a `SessionStore` protocol with 5 methods: `append`, `load`, `list_sessions`, `delete` and `list_subkeys`. It included `InMemorySessionStore` as a reference implementation, mirrored transcripts via `--session-mirror`, and allowed a session to be resumed from a store. Priya needs version 0.1.64 or later. She can study `InMemorySessionStore`, implement the protocol's methods against her own shared storage, and replace her copy script with session resume from that store.